Preserved thinking is the Claude Platform feature that determines whether a supported Claude model can use thinking blocks returned from earlier turns. Account standing is one factor in it. The Claude API can drop blocks that come from an account that isn't in good standing, in addition to the drops that occur when a newly chosen model can't read a block.